To undo unwanted changes to a Claude Data dashboard, a person can look at an older version first without risk, because selecting a version only opens a read-only preview. Clicking "Restore" is what takes effect, and it affects all viewers: anyone who opens the dashboard then sees that version. The restore itself is logged as a separate entry. View-only access allows neither editing nor restoring. All of this happens in the dashboard's version history.